An organization's permission rules for Claude Code are skipped when a separate program calls Claude Code's tools. One protection remains in that case, namely the sandbox that comes from **Allowed egress hosts**, the Enterprise Admin Console field listing hosts that sandboxed Bash commands can reach. Limiting the bypass itself takes controls outside Claude Code. A developer, with no administrator access, opens the tools to the other program by running `claude mcp serve`.